# How to audit a developer's computer before the HIPAA configuration is applied

The HIPAA configuration is an organization setting on Claude Enterprise plans, for organizations that handle protected health information and have a Business Associate Agreement (BAA) with Anthropic. It takes effect in Claude Code only when a developer signs in with a Claude Enterprise account and connects directly to the Claude API. Two checks show whether a computer is ready.

**1. Read the installed version.** Run this in a terminal. Bash, Zsh, and PowerShell all take the same command:

```bash
claude --version
```

Output of `2.1.285 (Claude Code)` or a higher number means the installation is supported. Claude Desktop has its own minimum, v2.19675.0, so an organization that works in both the terminal and the desktop app has to update both. Anthropic raises the minimum version over time, which makes this check worth repeating.

**2. Read the connection.** Run `claude`, enter `/status` at the prompt, and look at the **Status** tab:

- `Login method` and `Organization` appear when the session is signed in with a claude.ai account. For a Claude Enterprise account, `Login method` reads `Claude Enterprise account` and `Organization` names your organization.
- `API provider` appears only when the session uses a cloud provider or a Claude apps gateway.
- `Anthropic base URL` appears only when `ANTHROPIC_BASE_URL` is set.

An eligible computer shows the Enterprise login and your organization, with neither `API provider` nor `Anthropic base URL` present. If either of those two lines is there, the developer can keep using Claude Code, but the HIPAA configuration doesn't apply to that connection.